**What Claude does in Claude for Financial Advisors**

In the Claude for Financial Advisors plugin, Anthropic says, Claude prepares briefs and drafts and also stages actions for the advisor to approve. The example Anthropic gives of such an action is an update to a CRM, a customer relationship management system. Staging means that Claude sets the action up, and the approval of it is left to the advisor.